**No check line at all after an Auto mode test**

Ngozi, a contractor setting up Claude Desktop for a small law office's gateway, exports the logs after her trial, searches them, and finds nothing about the provider's review dated after her start time.

When `cli-diagnostics-log.txt` in the Claude Desktop diagnostic report has no `cli_api_auto_mode_server_check` line from the test, the session recorded nothing about the review. Ngozi first confirms that the session really ran with its permission mode set to **Auto**, the mode in which a safety check reviews Claude's actions. If it did, her next step is to update Claude Desktop. Should a later test produce a line that none of the result tables lists, or should the suggested steps not help, she shares the report with her Anthropic representative.